**Quick check: when nginx proxies the WebSocket for a Zoom RTMS app, the Zoom plugin's example sets HTTP/1.1 and forwards upgrade headers on top of `proxy_pass`, correct?**

Correct. In the quickstart for Zoom Realtime Media Streams (RTMS), part of the Zoom plugin in Anthropic's knowledge-work-plugins repository, the nginx location for the app's WebSocket carries three directives after `proxy_pass`:

```nginx
proxy_http_version 1.1;
proxy_set_header Upgrade $http_upgrade;
proxy_set_header Connection "upgrade";
```

The first sets the proxy's HTTP version to 1.1. The second fills the `Upgrade` header from the nginx variable `$http_upgrade`, and the third sets the `Connection` header to the literal string `"upgrade"`. In that example all three sit inside the `location /my-app/rtms-socket` block, where `/my-app` is a sample path prefix for a deployment behind nginx.